Someone looking for the separate desktop application for scientific work from Anthropic should know that it has closed. Its replacement is to turn on Claude Science inside Claude itself. A former user of the standalone app who wants to bring past work along goes to the address below, which adds that work to Claude:

```
https://claude.ai/move-claude-science
```